Two years into his career, a junior advisor feels buried. The products are complicated, he wants his clients to do better, and he has been told to grow his book of business. He asks a senior colleague whether any of the plugins for Claude speak to all three worries. She points him to Invesco for Advisors in the Claude marketplace. According to Invesco's listing, the plugin connects advisors with Invesco for solutions and practice support, and that support "can help you simplify complexity, strengthen client outcomes and grow what matters for your business." Those three aims line up with his three worries. She notes that this is Invesco's own description and that it says "can help." He can add the plugin with "Add to Claude" at claude.com/marketplace/plugins/invesco-for-advisors.